Priya runs a small recruiting agency, and her three coordinators spend most of each day on the same chores: sorting inbound messages, sending follow-ups, updating records. She wonders whether there is a product that lets a business build software helpers for that kind of work without removing the people.

Lindy is one such product. It is an AI-powered automation platform and a customer of Anthropic's Claude Platform. Businesses use Lindy to create AI agents, meaning AI-driven assistants that carry out tasks, and these agents work alongside human teams. According to Anthropic's case study of the company, the agents automate repetitive tasks so that people can focus on strategic, creative work. Lindy's stated vision was a platform where agents handle repetitive knowledge work while humans keep creative problem-solving, relationship building and strategic thinking.